The Zoom Cobrowse SDK has two distinct roles: the customer, who shares a browser session, and the agent, the support staff member who views or assists. Each role is integrated in a different way, yet both follow the same JWT authentication pattern, and a JWT token is required for each. The zoom-cobrowse-sdk skill in the partner-built Zoom plugin calls this mix of different integration methods and shared authentication its "Key Insight".